An adverse event (AE), in Anthropic's clinical-trial-protocol skill, follows the ICH-GCP definition given for protocol subsection 8.3.1: any untoward medical occurrence in a participant administered a pharmaceutical product or medical device, whether or not related to treatment. The definition includes unfavorable signs, symptoms or disease temporally associated with use of the intervention. The skill adds that worsening of a pre-existing condition counts as an AE.